A developer new to infrastructure work has been handed the ID of a non-human identity in her team's Anthropic organization and asked to read its details from Terraform. She is unsure how many fields she must fill in. With the Anthropic Terraform provider's `anthropic_service_account` data source, she fills in one. The schema lists a single required argument, `service_account_id`, a String that holds the ID of the service account (a named non-human identity within the caller's organization).

```hcl
data "anthropic_service_account" "example" {
  service_account_id = var.service_account_id
}
```

Every other attribute in the schema is a read-only string, so she reads those values and does not set them. They are `archived_at`, `archived_by_actor_id`, `created_at`, `created_by_actor_id`, `description`, `id`, `name`, `organization_role`, `updated_at` and `updated_by_actor_id`.